**Q: I'm brand new to this. Once I have the Figma plugin for Claude Code, how do I even point Claude at the screen I want built?**

You share a Figma URL and ask Claude to implement the design. That is the basic usage described in the Figma plugin's listing in the Claude plugin marketplace. The listing gives this example prompt:

```
Implement this Figma design: [paste Figma URL]
```

Replace the bracketed placeholder with the link to your own design. The plugin connects Claude Code directly to Figma design files, so the URL is how you tell Claude which design you mean. Beyond this plain-language request, the plugin also offers three slash commands: `/implement-design`, `/create-design-system-rules` and `/code-connect-components`.